**Q: Prompt injection with computer use in Claude Code: any defenses?**

Anthropic says it built computer use, the feature in Claude Cowork and Claude Code that lets Claude control your screen, mouse and keyboard, with safeguards that minimize risks, and it names prompt injection as one of those risks. The mechanism it describes works inside the model: while Claude is using your computer, Anthropic's system automatically scans activations within the model to detect such activity. The company's claim is that the safeguards minimize risk. It also says that it continues to improve them and that threats are constantly evolving.